**Tagging Messages tool runner spans with a conversation ID**

Tool spans from the Anthropic SDK's Messages tool runner carry a conversation ID only if the application supplies one. The option is `conversation_id`, written `conversationId` in TypeScript, Java and PHP, `ConversationId` in C#, and `option.WithOpenTelemetryConversationID()` in Go. The ID lands in the OpenTelemetry attribute `gen_ai.conversation.id`, and without the option the attribute is missing. For a tool use in a session, this same attribute holds the session thread ID. Tool spans that the Claude API emits for a Messages API request never include `gen_ai.conversation.id`.